**`CLAUDE_CODE_GIT_BASH_PATH`**

`CLAUDE_CODE_GIT_BASH_PATH` tells Claude Code on native Windows where Git Bash is located. Git Bash comes with Git for Windows, and Claude Code uses it for the Bash tool. Set the variable when Claude Code can't find Git Bash. It goes under the `env` key of your `settings.json` file, and its value is the path to `bash.exe`:

```json
{
  "env": {
    "CLAUDE_CODE_GIT_BASH_PATH": "C:\\Program Files\\Git\\bin\\bash.exe"
  }
}
```